A first task for Claude Code should be real but contained. The ideal candidate is a bug or chore that the developer has been postponing because it is tedious rather than difficult. Anthropic's Claude Code champion kit, a guide for engineers who help their teams adopt the tool, offers this as the response to the common question "What should I try it on first?" and suggests the Common workflows guide as the follow-up resource.